**Self-test: name the Claude Code setting**

Cover the answers and try each question. "Any file" means user (`~/.claude/settings.json`), project (`.claude/settings.json`), local (`.claude/settings.local.json`) or organization-managed settings.

**1. A project's `.mcp.json` lists several MCP servers and you want to refuse one. Which key applies, and what are its siblings?**
`disabledMcpjsonServers` rejects specific servers. Its siblings are `enabledMcpjsonServers`, which approves specific servers, and `enableAllProjectMcpServers`, which approves all of them with no prompt. The three keys can go in any file.

**2. The primary model is overloaded. Where are the backups named?**
They are named in `fallbackModel`, which any file accepts.

**3. What stops the `/model` Default choice from falling outside the `availableModels` allowlist?**
`enforceAvailableModels` keeps it inside the list, and it has the same any-file scope.

**4. The session quality survey appears more often than you like. Which key changes that?**
`feedbackSurveyRate` adjusts the survey's frequency from any file.

**5. An older user settings file contains `feedbackDrafts`. What happened to that key?**
It was removed on December 7, 2026, along with Claude-drafted feedback. It had been scoped to user or managed settings. It is a different key from `feedbackSurveyRate`.

**6. A vim user also dislikes emoji suggestions while typing prompts. Which two keys help?**
`editorMode` provides vim key bindings in the input prompt, and `emojiCompletionEnabled` turns off `:shortcode:` emoji suggestions and replacement. Either can be set in any file.